**Q: Every morning I copy a Jira ticket, paste it into the terminal for Claude Code, and repeat. It feels silly. Can Claude just read the tracker itself?**

Yes, through an MCP connector, which wires Claude Code into an outside tool such as your tracker. One config file, `.mcp.json` at your project root, connects Claude to GitHub, Jira, Linear or whichever issue tracker you use, so pasting tickets becomes unnecessary.

Once it's connected, finding the work and doing it happen in one conversation. You might ask:

```
what's the top-priority issue assigned to me?
```

and follow with:

```
go ahead and fix it
```

Claude looks up the issue and then works on the fix in that same conversation.